**We're designing chat storage for a Claude API app that replays thinking blocks. The plan is tidy `Message` classes that we rebuild requests from. Good idea?**

Not for replay. Preserved thinking checks that the conversation before each replayed `thinking` block is unchanged, and a round trip through your own message model tends to be lossy. Interior whitespace shifts, numbers get reformatted, keys get coerced and text gets trimmed. The API diagnoses this as pattern `reserialized`, kind `blocks_modified`: many blocks of different types, each differing slightly.

The typical sources are `from_dict`/`to_dict` conversions, JSON re-encoding of the history, and `.strip()` on content. Persist the wire JSON, meaning the messages as they were actually sent and received, and replay that. Never rebuild `messages` from domain objects.